Tomás runs a small bakery, and his name, phone number and a short life story have been on the shop's public website for years. A friend who uses Claude Pro tells him that AI companies train on web content, and Tomás asks whether Anthropic went looking for details about him.

According to Anthropic, when it gathers the material used to train models such as Claude, it is not looking for information about particular individuals. Some of that material will still incidentally contain personal data, meaning the data comes along with other content without being sought. Names, contact information, and work or biographical details are examples. Details of the kind on the bakery's site could therefore be present incidentally. Someone in Tomás's position who has a concern can make a privacy rights request relating to Anthropic's training data.